Downloading, making thumbnails, adding subtitles, producing clips and asking questions each have named tools when Claude works with video. In that order they are `download_stream` and `download_timeline_render`; `generate_thumbnail`; `add_subtitles`; `generate_clip`, `compile_clips` and `create_highlight_clip`; and `ask_video` and `ask_collection`. These nine names appear in the tool list of the VideoDB connector in the Claude marketplace.